A QA tester has a few minutes with a new build of a Windows app that embeds Zoom meetings. She needs a fast smoke test that tells her whether the basics work before handing it back to developers.

The Meeting SDK Windows runbook in the partner-built Zoom plugin for Claude, found in Anthropic's knowledge-work-plugins repository, lists three quick probes. Init and auth should succeed before any join/start attempt. The join/start flow should complete once on the target platform without stale state. The core media controls, which are audio, video and share, should respond to the expected events. The tester checks that initialization and authentication finish first, joins a single meeting on the target Windows platform while watching for leftover state, and then tries audio, video and sharing in turn.